# Three levels of compatibility with async tools

Async tools on the Claude Messages API let an application answer a slow custom tool call immediately with a running result, a `tool_result` whose `status` is `"running"`. The outcome follows in a late result, a second `tool_result` for the same call. The application also declares the wait tool, which Claude calls when it has nothing else to do or say until a result arrives. No beta header of their own is needed. Other platform features relate to this mechanism at one of three levels.

**Unavailable.** Batch processing can't carry async tools: a batched request with the wait tool or a result `status` ends with an `errored` result. Compaction on demand is also ruled out. Once `messages` holds a running result or a late result, setting `compaction` returns a 400 error, and this remains so after all calls have ended. The `compact_20260112` edit, which compacts at a token threshold, is a different mechanism from the `compaction` parameter and is supported.

**Usable with limits.** Server tools, the MCP connector and programmatic tool calling can share a request with async tools, but none of their own calls can be async. The `thread` request field also works only within limits, which you should check before sending it.

**Supported.** Thinking blocks in earlier responses are supported. Take care before adding or editing the wait tool entry in a conversation that has started, or before editing or dropping an earlier call or result. Forced tool use works wherever the model and the thinking setting permit it. Because the wait tool is one of the request's tools, a `tool_choice` of `any` may select it and a `tool_choice` of `tool` may name it.